**The coefficients 298, 409, 100, 208 and 516**

Five coefficients drive the color conversion of Zoom Video SDK frames in the Zoom plugin's WinForms guide. All three channels start from `298 * (Y-16)`. Red adds `409 * (V-128)`, green subtracts both `100 * (U-128)` and `208 * (V-128)`, and blue adds `516 * (U-128)`. Every channel finishes with `+ 128` followed by `>> 8`, so red in full is `(298 * (Y-16) + 409 * (V-128) + 128) >> 8`. The guide labels this integer YUV420 to RGB conversion as ITU-R BT.601.